**Knowing when a Drive sync has caught up**

A client paging through Google Drive's changes feed has to tell whether more changes are waiting or the end has been reached. The response to `GET /changes` in the Drive API v3 answers this through the token it carries. If further pages remain, it holds `nextPageToken`. Once the client is up to date, a different token appears, and the google-drive plugin's reference in `anthropics/claude-tag-plugins` says to save it for next time. That token to keep is `newStartPageToken`.

```
GET https://www.googleapis.com/drive/v3/changes?pageToken=STORED_NEW_START_PAGE_TOKEN
```